**How do I take just one workspace off a Claude API telemetry destination's list? I don't want to delete the destination by accident.**

Send a DELETE request to the path that names both the destination and the workspace. This is the beta endpoint Remove a Telemetry Destination Workspace:

```
DELETE /v1/organizations/telemetry_destinations/{destination_id}/workspaces/{workspace_id}
```

It removes that one workspace from the destination's workspace list. The call to keep apart from it is the shorter `DELETE /v1/organizations/telemetry_destinations/{destination_id}`, which deletes the destination together with its workspace list. The trailing `/workspaces/{workspace_id}` part of the path is what distinguishes removing a single workspace from deleting the whole OpenTelemetry destination.